`createPlug` is the TRES Finance GraphQL mutation for a one-time plug of a reconciliation gap. All nine of its arguments are required, and the tres-recon-gaps skill of the TRES Finance plugin for Claude Code selects the transaction's `id`, `identifier`, `platform` and `timestamp` from the result:

```graphql
mutation CreatePlug(
  $hash: String!
  $platform: Platform!
  $timestamp: DateTime!
  $belongsToId: ID!
  $assetId: ID!
  $assetIdentifier: String!
  $amount: Float!
  $direction: Direction!
  $thirdPartyIdentifier: String!
) {
  createPlug(
    hash: $hash
    platform: $platform
    timestamp: $timestamp
    belongsToId: $belongsToId
    assetId: $assetId
    assetIdentifier: $assetIdentifier
    amount: $amount
    direction: $direction
    thirdPartyIdentifier: $thirdPartyIdentifier
  ) {
    transaction { id identifier platform timestamp }
  }
}
```